**Who enters the tenant ID**

An administrator whose identity provider signs the organization's identity assertions still has a manual task after clicking **Connect** in Claude's auto-connect setup: if the connector uses a tenant ID, it goes into the identity provider by hand. An administrator relying on Claude-issued assertions skips that task, because Claude records the value. The value in both cases is the workspace ID the connector returns as `aud_tenant` during express admin setup, part of Enterprise Managed Auth on Claude Team and Enterprise plans.